Ten Claude models get their detailed documentation in a document shared with one other model named in the title. Claude Fable is paired with Claude Mythos three times, at versions 5, 5.1 and 5.2. Claude Opus is paired with Claude Sonnet at version 5.6, and Claude Haiku is paired with Claude Sonnet at version 3.5. That makes five paired system cards, each titled on the pattern of the Claude Fable 5 and Mythos 5 System Card.